`client.beta().organization().claude_code().managed_settings().configuration()` is the Anthropic Rust SDK's beta resource for the configuration of an organization's Claude Code managed settings. Its two methods use one path, `/v1/organizations/claude_code/managed_settings/configuration`. `retrieve(ConfigurationRetrieveParams)` sends `GET`, and `update(ConfigurationUpdateParams)` sends `POST`. Whichever one is awaited, the returned type is `BetaClaudeCodeManagedSettingsConfiguration`.

```rust
// params: ConfigurationRetrieveParams
client
    .beta()
    .organization()
    .claude_code()
    .managed_settings()
    .configuration()
    .retrieve(params)
    .await
// returns BetaClaudeCodeManagedSettingsConfiguration
```